When every configuration item has been verified and a system still fails, another pass over the config is the wrong next step; the responder should look at what really reaches the receiver. Getting to that point takes a written list of each condition that ought to make things work, with a result beside it. Anthropic's On-Call Kit presents this list in its deploy-rollout triage reference as the "paper checks" table and describes it as the signature move.